**One permission for every tool on an MCP server**

An MCP server can supply several tools to Claude Code, and a single permission pattern can cover them all at once. Allowing or denying a whole server's tools this way became possible on December 15, 2025, with Claude Code 2.0.70. The pattern ends in an asterisk wildcard and is written `mcp__server__*`, where the middle part names the server.